Swim coaches at a club upload lap times and ask for three things: which swimmers are improving, a spreadsheet to hand out at practice, and a lane rotation that still works after someone changes the headcount. The developer of the club's Claude API app currently gets prose estimates back and builds the handout by hand.

All three requests line up with what the code execution tool on Claude Platform is for. It runs Python and Bash in a sandboxed container, and through that code Claude can analyze data, generate files, and iterate on solutions. Finding the improving swimmers is data analysis. The handout is a generated file. The lane rotation is a solution to iterate on, where Claude runs code, looks at the outcome, and revises it. One tool covers the whole coaching workflow because each job comes down to running code.